# How to reuse one callback across events in the TypeScript Claude Agent SDK

A single hook callback can serve several events, provided each event's matcher is written for the right value. These steps register one status reporter for tool calls and for notifications.

1. **Build on the shared input fields.** Whatever the event, the input includes `session_id`, `cwd` and `hook_event_name`. Hooks on tool calls add `agent_id` and `agent_type` when they fire inside a subagent, so treat those two as optional.

2. **Work out what each matcher tests.** The `matcher` string is optional and defaults to `undefined`. For tool-based events such as `PostToolUse`, it is compared with the tool name. For `Notification`, it is compared with the notification type, so a tool-name pattern copied there would be tested against the wrong value. Patterns obey the rules used for matchers in Claude Code settings files.

3. **Supply `hooks`.** This array of callbacks is required on every matcher.

4. **Set `timeout` if the default doesn't suit.** The unit is seconds. If you omit it, Claude Code uses the event's default timeout, and SDK callbacks take the `command` hook defaults.

```typescript
const report: HookCallback = async (input, toolUseID, { signal }) => {
  console.log(input.hook_event_name, input.session_id, input.cwd);
  return {};
};

for await (const message of query({
  prompt: "Your prompt",
  options: {
    hooks: {
      PostToolUse: [{ matcher: "Write|Edit", hooks: [report], timeout: 5 }],
      Notification: [{ hooks: [report] }]
    }
  }
})) {
  console.log(message);
}
```

The `PostToolUse` entry fires after successful `Write` and `Edit` calls and allows five seconds. The `Notification` entry omits the pattern deliberately, so it runs for all notifications under the default timeout.